**Q: My project lives on GitLab, so why is Claude Code's `/ship` talking about `gh` and GitHub?**

Check whether your clone also has a github.com remote. Both `/ship`, which opens a pull or merge request, and `/steward`, which starts Claude's follow-up work on one that's already open, treat a checkout as a GitHub checkout when a remote is on github.com. This applies to GitLab, Bitbucket, and Azure DevOps repositories alike.

List your remotes in your shell:

```
git remote -v
```

If a github.com remote appears and you don't need it, remove it. For a remote named `upstream`:

```
git remote remove upstream
```